**Puzzled here. I set `clear_at_least` to 5,000 tokens, my prompt passed the trigger, and I figured the API would at least remove what it could. It removed nothing. Bug?**

That matches how the option works. In the Claude API's context editing beta (header `context-management-2025-06-27`), `clear_at_least` on the `clear_tool_uses_20250919` strategy guarantees a minimum number of tokens cleared each time the strategy activates. If the API can't clear at least that amount, the strategy isn't applied.

```python
{
    "type": "clear_tool_uses_20250919",
    "clear_at_least": {"type": "input_tokens", "value": 5000},
}
```

The reason is prompt caching. Clearing tool results invalidates cached prompt prefixes and incurs cache write costs, so this floor helps determine whether a clear is worth breaking the cache. The option has no default, so a minimum applies only when you set one.